A question about something that happened in August 2026 lands inside the dependable range of some Claude models and outside that of others. For Claude Opus 5.6 and Claude Sonnet 5.6, knowledge is most extensive and reliable through October 2026. For Claude Haiku 5.5, Claude Fable 5.2 and Claude Mythos 5.1, that range ends four months earlier, in June 2026. The date that marks this boundary is the model's reliable knowledge cutoff.